**Q: I sent `ttlMs: 3600000` for my MCP webhook. I get exactly an hour, right?**

Not necessarily. In the Model Context Protocol (MCP) Events extension (SEP-3415, created 2026-10-05, status Final), `ttlMs` is only the client's optional suggested lifetime. The authoritative grant is `refreshBefore`, always present in the `events/subscribe` response as an ISO 8601 expiry timestamp, or `null` for no expiry.

The grant SHOULD be no later than your suggestion, with one exception: a server MAY clamp an impractically short suggestion up to its minimum TTL. A server MUST NOT return `null` unless you sent `ttlMs: null`.

Unless granted no expiry, your client MUST call `events/subscribe` again with the same subscription key before `refreshBefore`. The server grants a TTL again on each refresh, so read the new value every time.